**The delay after saving a new default workspace**

The default workspace setting of a Linked billing app names the workspace in which requests with customers' own access tokens run. Saving a new value in the Claude Console doesn't take hold instantly: it needs a few minutes to reach `auth.claude.com`. A token refresh during that period can return tokens that still run in the earlier workspace. For this reason, the move procedure puts a wait between saving and refreshing customers' OAuth tokens. Linked billing is part of the Claude Platform OAuth beta.